Once your previous AI provider has produced its list of memories, copy that text and open Claude's import flow on the web or Claude Desktop. The flow shows two things: the export prompt that Anthropic recommends and a text box. The exported text goes into the box, and clicking "Add to memory" sends it to Claude. These steps describe the legacy memory experience, which remains in a small number of Team and Enterprise organizations and where importing is still experimental.